`./scripts/test` runs the tests of the anthropics/anthropic-sdk-java repository, the home of the Anthropic SDK for Java. Most of those tests run against a mock server generated from the OpenAPI spec. The script starts that server and shuts it down when it finishes, so there is usually nothing to set up. No path to the spec is needed either, because the spec URL is read from `.stats.yml`.

```sh
$ ./scripts/test
```